A record of an unanticipated problem has to do more than describe what happened. It also explains why the event satisfies the criteria for that category, lists the steps taken so that it does not recur, assesses the effect on the research and its participants, and notes which protocol amendments or corrective actions were put in place. This list of documentation items belongs to Section 8.4 of the protocol produced by Anthropic's clinical-trial-protocol skill, found in the GitHub repository anthropics/healthcare.